**Q: First time doing this. Anthropic approved our company, and I'm supposed to enable Enterprise Frontier Safeguards. What do I open first?**

Start by reading rather than clicking: go over what getting access changes, since accepting the terms is something you can't undo yourself.

Next, go to the Verification Portal at https://portal.anthropic.com. Under **Programs**, open **Enterprise Frontier Safeguards** (EFS, in beta) and click the setup button displayed there. **Finish setup** is one example of its label.

You then answer how each of your organizations is used. Go by the setup guide's definitions of internal use and customer use rather than your own reading of those words, and note that selecting **Customer use** can't be reversed on your own. Confirming the program requirements and accepting the terms come after that.